**Runbook: quarterly check of the Claude model behind a production service**

Our ticket-routing service calls the Claude API with Claude Haiku 4.5, an older model. Older models might still be available, but Anthropic advises defaulting to the latest ones where possible. Once a quarter, the service owner answers four questions.

**How long can we rely on this model?** Open the Model deprecations page at https://platform.claude.com/docs/en/about-claude/model-deprecations. It gives the lifecycle status and the retirement commitment for every Claude model. Record both for the model in use and for any candidate. Claude Haiku 5.5, for instance, will be retired not sooner than October 7, 2027.

**Is it still the right model?** Rework the decision with the Choosing a model guide in the Claude Platform docs, which helps you set criteria and then select a model for the use case. Our criteria are volume and latency. Claude Haiku 5.5 is described as intended for high-volume, latency-sensitive tasks such as classification, extraction and routing.

**What would it cost?** Base rates are quoted per MTok, meaning per million tokens. Claude Haiku 4.5 costs $1 per input MTok and $5 per output MTok, while Claude Haiku 5.5 starts from $0.10 and from $0.50. For the complete picture, use the Pricing page, which also covers batch discounts and prompt caching rates. The price of a cache read differs by model, so look up the candidate's own rate and never reuse the old figure.

**Do our prompts need attention?** If a switch is proposed, consult Anthropic's Prompting best practices guide. It pairs general advice with advice for particular models.